Provisioning automation that only wants to confirm what it stored on a Claude workspace can use the plain request, which lists that workspace's rate limit overrides and nothing else. A proxy that needs the workspace's applicable limits also needs the values passed down from the organization, and the plain request omits them. Both jobs use the Rate Limits API endpoint `/v1/organizations/workspaces/{workspace_id}/rate_limits` with Admin API credentials. The second job adds the query parameter `include_inherited=true`.